**Permissions granted by the Claude GitHub App**

The Claude GitHub App, which serves the Claude Code GitHub Action and other Claude features that integrate with GitHub, receives fifteen permissions at installation, at two access levels.

Read and write: Actions, Checks, Contents, Discussions, Issues, Pull requests, Repository creation, Repository hooks, and Workflows.

Read only: Administration, Dependabot alerts, Members, Merge queues, Metadata, and Statuses.

One set covers all of the app's features, so not every entry is used by the Claude Code GitHub Action.